**I listed `ListWorkspaces` by name in my policy on Claude Platform on AWS, with my workspace ARN as the resource, and still can't enumerate workspaces. Would the wildcard action fix it?**

No, because the `Resource` is the problem. `ListWorkspaces`, like `CreateWorkspace`, is account-scoped, so a statement constrained to a workspace ARN does not grant it. Switching to `aws-external-anthropic:*` changes nothing: the wildcard includes account-scoped actions, but the workspace ARN constraint silently filters them out. Keep your workspace-scoped statement and add a separate one for the service account that must enumerate workspaces:

```json
{
  "Effect": "Allow",
  "Action": "aws-external-anthropic:ListWorkspaces",
  "Resource": "*"
}
```